# Design note: mapping an approval dialog onto Claude Agent SDK responses

A dialog for Claude's tool requests can cover six outcomes: approve, approve with changes, approve and remember, reject, suggest an alternative, and redirect entirely. Five of them are return values of the `canUseTool` callback (`can_use_tool` in Python). The three approvals are allow results, while rejecting and suggesting an alternative are deny results. Redirecting sends Claude a completely new instruction through streaming input.

Two of the approvals add something to the allow result.

**Changed input.** To move `/tmp` paths in a `Bash` command to `/tmp/sandbox`, copy the input, rewrite `command` and return the copy.

```typescript
const sandboxedInput = {
  ...input,
  command: (input.command as string).replace(/\/tmp/g, "/tmp/sandbox")
};
return { behavior: "allow", updatedInput: sandboxedInput };
```

```python
sandboxed_input = {**input_data}
sandboxed_input["command"] = input_data["command"].replace("/tmp", "/tmp/sandbox")
return PermissionResultAllow(updated_input=sandboxed_input)
```

**Remembered rule.** The third callback argument holds suggested permission rules, and echoing one back lets matching calls skip the prompt. A TypeScript callback declared as `async (toolName, input, { suggestions = [] })` handles the "always" button this way:

```typescript
const persist = suggestions.filter((s) => s.destination === "localSettings");
return { behavior: "allow", updatedInput: input, updatedPermissions: persist };
```

The TypeScript dialog should hide that button when the request's options carry `suppressAlwaysAllowRule: true`, a hint that requires Agent SDK v0.3.268 or later and is absent from Python's `context`.

The Python version reads the suggestions from `context` and requires `claude-agent-sdk` 0.1.80 or later:

```python
persist = [s for s in context.suggestions if s.destination == "localSettings"]
return PermissionResultAllow(updated_input=input_data, updated_permissions=persist)
```